Validated AWS architecture diagrams in draw.io XML format are one of the outputs available from a plugin in the Claude marketplace. Its listing states the capability in one line: "Generate validated AWS architecture diagrams as draw.io XML." The plugin that offers this is Deploy on AWS, whose main job is deploying applications to Amazon Web Services.